QuickBooks in Claude, the plugin released on December 8, 2026, marked a first for Intuit, according to Anthropic. Until then, Anthropic said, Intuit had not made it possible for its customers to work directly in their general ledger through an AI partner. The general ledger is the master record of a business's transactions.